**Creating, changing and removing Zoom Contact Center roles**

A new Zoom Contact Center role is made by sending POST to `/contact_center/roles` (`createRole`), and a GET on that same path returns the list of roles (`listRoles`). Working with one existing role requires its ID at `/contact_center/roles/{roleId}`, where PATCH updates it (`updateRole`), DELETE removes it (`deleteRole`) and GET reads it (`getRole`). The partner-built Zoom plugin in the anthropics/knowledge-work-plugins repository counts these among the 10 operations of the Roles tag.